`pending_configuration`, `available`, `active`, and `draining` are the values of `status.type` that the Admin API reports for a customer-owned Amazon S3 bucket in Enterprise Frontier Safeguards (beta). Each matches a Claude Console status:

| `status.type` | Console status | Meaning |
| --- | --- | --- |
| `pending_configuration` | Needs setup | Registered, not yet activated |
| `available` | Ready | Activated, used by no workspace |
| `active` | Active | At least one workspace is set to use it |
| `draining` | Draining | No workspace uses it now, but at least one did before |